"Not sooner than December 21, 2027" sets a lower bound on when a model can be retired, without announcing a shutdown for that day. Counting back twelve months gives the release date, December 21, 2026. A team writing a roadmap can use the pair of dates to see at least one year between launch and any retirement. Both dates belong to Claude Sonnet 5.6, whose status is listed as Active (latest).